**Continuing a gene expression analysis in other tools**

Researchers who want to revise a heat map, adjust a pathway comparison, or rework a summary document in their preferred software do not have to treat those outputs as final. Each one can be downloaded and then edited. This holds for the files that Claude creates in the course of genomic data analysis, which are delivered as fully editable files.